**Looking for the off switch on Opus 5.6**

Priya does quick renames and small edits in a Rails app with Claude Code on Opus 5.6. She wants less deliberation before each answer, so she presses `Option+T` on her Mac, and the toggle reports `Thinking can't be turned off`. The thinking row in `/config` shows the same message.

This is expected. Extended thinking, the reasoning Claude emits before it responds, can't be disabled in Claude Code on Opus 5.5 and later, Sonnet 5.5 and later, Haiku 5.5, or any of the Fable models. Opus 5.6 falls in that group, so neither the session toggle nor the `/config` setting will switch it off.

What Priya can change is the amount of thinking. For these models the control is the effort level, so she runs `/effort` and picks a lower level.